**What do I need in place before using tres-erp-rule-suggestions?**

There are two prerequisites. Claude Code has to be installed and working, and a tres-finance MCP server has to be configured and connected to the organization you want to work on. That server is the skill's link to the platform: it must provide GraphQL access to the Tres Finance API. The skill, part of the TRES Finance plugin, guides users through creating ERP accounting rules for crypto organizations, and it does all its data fetching, validation and rule application through this MCP server, with no scripts or database access required.